**Q: I'm new to this. Slack conversations can go on forever, so what about Claude is supposed to let it handle a really long discussion?**

Anthropic's customer case study on Slack points to Claude's extensive context window, meaning the amount of text a model can take in at once. It lists this as one of the technical advantages behind Slack's AI features and describes the capability as industry-leading. Two things are credited to it: Claude's ability to process lengthy discussions, and its ability to provide personalized tone and format for user interactions. The case study also counts both among the results Slack achieved through its collaboration with Anthropic.